Priya runs a small translation agency and has submitted a large set of requests to Claude in one go. Minutes later she notices that every prompt names the wrong target language, and she wants to stop the whole job.

What she submitted is a Message Batch in the Claude API, and the Message Batches API has a cancel endpoint (listed in the beta reference). She sends a POST request to this path:

```
POST /v1/messages/batches/{message_batch_id}/cancel
```

The one path parameter, `message_batch_id`, is a string holding the ID of the Message Batch, such as `msgbatch_013Zva2CMHLNnXjNJJKqJ2EF`. The call works at any point before processing ends, although requests that are already in progress and cannot be interrupted may still complete.